**Half bug fixes, half documentation lookups**

*That's our traffic on Claude Haiku 4.5 with the advisor tool. I don't want to sacrifice either half. What are my choices?*

You have two. The first is to keep Anthropic's standard suggested blocks: the timing block (when the executor calls the stronger advisor model) and the advice block (how it treats the guidance). The second is to swap in the Haiku coding block conditionally, gated on a workload-type signal your application already computes, so bug fixes get it and lookups don't. Avoid applying the Haiku coding block to everything. A close variant raised coding pass rates by roughly 7.5 percentage points but cost roughly 4 points of accuracy on an internal browse-comprehension benchmark, both relative to the built-in default. The advisor tool is in beta.